**Q: I just cloned anthropics/claude-agent-sdk-python. What do I run to lint, format and typecheck my changes?**

The repository's CLAUDE.md project file gives two tools for this: ruff for lint and style, and mypy for type checking. The first ruff command checks for issues and fixes them automatically, and the second one formats the code.

```bash
# Lint and style
python -m ruff check src/ tests/ scripts/ --fix
python -m ruff format src/ tests/ scripts/

# Typecheck
python -m mypy src/ scripts/
```

The directory lists differ between the two tools. Both ruff commands cover `src/`, `tests/` and `scripts/`, while the mypy command names only `src/` and `scripts/` and leaves `tests/` out.